A status code that the Anthropic Go SDK normally retries, such as a 5xx server error, does not always lead to a retry of `client.Messages.New()`. For this method and most others, a header on the Claude API response takes priority over the status: `false` means no retry and `true` means retry. That header is `x-should-retry`, and the status decides only when a response lacks it.